A design system can be pinned so that it shows up in every member's picker, which is one case of pinning a Claude artifact for an artifact type. Such a pin leaves access to the artifact as it was and alters neither of the artifacts the record names. The Compliance API feed (`GET /v1/compliance/activities`) gives the template-defining published artifact in `type_claude_artifact_id` and the change in `action` (`"pinned"`, `"unpinned"` or `"unspecified"`). This is the `ClaudeArtifactTypePinUpdated` object, of type `claude_artifact_type_pin_updated`.